**So we picked Claude out of Model Garden, and now I can't work out which Anthropic organization our usage belongs to. Did we skip a step?**

You didn't skip anything: that route has no Anthropic organization at all. Claude models in Model Garden are Claude Models on Google Cloud (Google managed), the offering in which Google operates Claude models as part of Google Cloud's Agent Platform.

Google's role extends to limits and money as well. Google Cloud manages the rate limits, and Google Cloud bills your charges as Agent Platform usage. A new Anthropic organization for your project comes only with the other offering, Claude Models on Google Cloud (Anthropic managed), where Anthropic operates the Claude API and manages the rate limits itself.